Pointing a Java application at Claude on a cloud platform involves one change to the build and one to the client setup. In the build, the platform artifact of the Anthropic Java SDK joins `anthropic-java` without replacing it. In code, the `Backend` class from that artifact (such as `VertexBackend`, `BedrockBackend`, `FoundryBackend`, or `AwsBackend` in beta) is created and passed to the client builder's `.backend()` method.

```kotlin
implementation("com.anthropic:anthropic-java:3.27.0")
implementation("com.anthropic:anthropic-java-vertex:3.27.0")
```

```java
AnthropicClient client = AnthropicOkHttpClient.builder()
    .backend(VertexBackend.fromEnv())
    .build();
```